**Do I pay for thinking I can't see on Claude Opus 5.6?**

*The `thinking` blocks in my Messages API responses are blank, so I assumed they're free and take nothing from my output limit. Right?*

No on both counts. On Claude Opus 5.6 (`claude-opus-5-6`), thinking tokens are billed as output tokens even when the response doesn't return their text. They also count toward `max_tokens`, so set that limit with room for thinking as well as the visible answer.

Thinking can't be disabled on this model, but you can spend fewer tokens on it by lowering the effort level, which controls how much the model thinks. The default is `medium`, and `low` sits below it:

```json
"output_config": { "effort": "low" }
```